A security-scanning bot buffers news from a long scan. Mid-scan it once queued "ports checked" and then "scan finished" with no Claude reply in between. Another time it sent the finished report twice in a row. Both requests failed with the 400 error `each tool_use must have a single result`.

For async tools in the Claude Messages API, the repair depends on the older of the two results. In the first case it is a progress update, so replace the pair with one block holding both outputs and the newer result's `status`:

```json
{
  "type": "tool_result",
  "tool_use_id": "toolu_scan_7",
  "status": "completed",
  "content": [{"type": "text", "text": "Ports checked. Scan finished."}]
}
```

In the second case the older result is already final. Drop the newer one, because a call accepts no more results after its final result.